The cell-safety rule in the `/claim-chart` skill of Anthropic's claude-for-legal repository tells Claude to check the first character of every cell value before writing it. If that character is `=`, `+`, `-`, `@`, tab (`\t`) or carriage return (`\r`), Claude prepends a single apostrophe (`'`), which neutralizes formula interpretation in Excel and Sheets. The rule applies to CSV, XLSX and Sheets outputs. Cells where the prefix was applied are logged so the reviewer can see which quotes were neutralized.